**A plain `terraform destroy` won't remove Anthropic's access**

Nothing gets destroyed, not even the IAM roles, if you run `terraform destroy` with no `-target` in the folder for a customer-owned Amazon S3 bucket used with Enterprise Frontier Safeguards (EFS, in beta). The command simply fails. The cause is a protection placed on the bucket, its settings, its bucket policy and the key, and that protection is `prevent_destroy`.